Two co-founders of a meal-kit business disagree about their emails. One prefers short messages sent in the morning, and the other wants longer ones sent at night. They would like to settle it with data.

An A/B test sends different versions to different portions of an audience and compares the results. The email-sequence skill in Anthropic's Marketing plugin includes a section of A/B test suggestions in its output, and it tells Claude to recommend 2-3 tests. The candidates it names are subject lines, CTA (call to action) text, send time and email length. For these tests, Claude is to state what to test, how to split and how to measure the winner.

Send time and email length are both on that list, so the founders' two disagreements match tests the skill names. They get the suggestions with the rest of the sequence after running `/email-sequence`.